**`owner`, `marketplace_id`, and `name` read together (Plugins API)**

`owner` tells you which kind of marketplace holds a plugin in the Claude Enterprise Plugins API. `{"type": "organization"}` marks a plugin in one of the organization's marketplaces, and `{"type": "user", "user_id": "user_..."}` marks one in a member's personal marketplace. `marketplace_id`, prefixed `marketplace_`, identifies that marketplace. `name` is unique only within it, not across the organization. Ownership also decides stability: an organization-owned plugin keeps its `name`, while a member-owned plugin's `name` changes if the member renames it in claude.ai.